**Why is my name on that pull request?**

Tomás arrives on Monday to find a pull request, a Slack message and a Linear ticket, all under his name, all created while he was asleep. He had expected some bot account to appear as the author.

The cause is the Claude Code cloud scheduled task he set up, a saved prompt that runs automatically in the cloud. Scheduled tasks, which are in research preview, belong to an individual claude.ai account. Whatever a task does through the owner's connected GitHub identity or connectors appears as that person. Commits and pull requests carry Tomás's GitHub user, while Slack messages, Linear tickets and other connector actions use his linked accounts for those services.

Ownership also covers consumption: each run of the task counts against the usage and limits of his own account.